`cancel_queued: true` is a setting on the `interrupt` control request, for clients that drive the Claude Code CLI's control protocol directly rather than through the TypeScript Agent SDK's `interrupt()` method. It cancels every message that would otherwise be listed as pending in the receipt's `still_queued` array. The receipt lists those messages under `cancelled`, `still_queued` is empty, and none of them run. Claude Code v2.1.219 and later advertises support with the `interrupt_cancel_queued_v1` capability in `SDKSystemMessage.capabilities`. Older CLIs ignore the field and let queued messages run as usual.